**Q: Does Claude's Batch API work in a workspace with Enterprise Frontier Safeguards?**

Only partly. Enterprise Frontier Safeguards (EFS) is the beta Zero Data Retention (ZDR) offering based on customer-owned storage, and some organizations can't use the Batch API at all in a workspace that has it enabled. Confirm your organization's status before building on batches.

Organizations that can use it face limits: batches aren't eligible for ZDR, and their team can't review batch requests.

There is a fallback whether or not batches are open to you. Send each request individually through the Messages API, which EFS covers in an EFS-configured workspace regardless of model.